`anthropic_beta_workspace` is a resource in the Anthropic Terraform provider, which is in public beta. It manages the same workspace that the `anthropic_workspace` resource manages, but it includes the arguments that are still in beta. Its addition is `inference_data_privacy`, the argument that attaches External Storage to the workspace. Because both resource types describe the same workspace, a given workspace should be managed with one of the two types and not with both.